# Code review: a settings file for a self-hosted Claude Managed Agents server

A teammate proposed this `compose.config.yaml` for a self-hosted Claude Managed Agents server that runs on Docker Compose with PostgreSQL:

```yaml
server:
  max_connections: 20
store:
  backend: postgres
  allow_unencrypted_credentials: true
  credentials_encryption_key: "<new key>"
  credentials_encryption_keys_retiring: "<old key>"
```

**Blocking: `credentials_encryption_key` is in the file.** This key encrypts the credentials stored in the database, and it is an environment-only setting, so the server refuses to start when the file contains it. Its place is `CMA_STORE__CREDENTIALS_ENCRYPTION_KEY`, holding 32 random bytes in base64. The Compose install already sets that variable, as does the Kubernetes install.

**Blocking: `credentials_encryption_keys_retiring` has the same problem.** Earlier keys that the server should still decrypt with during a rotation go in `CMA_STORE__CREDENTIALS_ENCRYPTION_KEYS_RETIRING`. That setting works only alongside a current encryption key. Remember that Compose passes only the variables named in the `environment:` list of the `cma-server` service.

**Remove `allow_unencrypted_credentials: true`.** The flag, `false` by default, permits startup with no encryption key, and a server without the key writes credentials to the database as plain text. It does not lift the requirement for every deployment. Docker Compose always needs the key, and so does any database that has ever had one.

**Question: how was `max_connections: 20` chosen?** The count includes event streams, worker polls, and health probes on `server.addr`. When all 20 slots are taken, the next connection waits for one to close or for its client to give up. If this deployment moves to Kubernetes, probes that wait too long will lead the kubelet to restart the pod. The default, `0`, imposes no cap.

The suggested revision is:

```yaml
store:
  backend: postgres
```